Fiona's bicycle repair shop keeps its books in the UK, and she asks for a rough idea of her quarterly tax payment.

She will not get a US figure from the tax-season-organizer skill in Anthropic's Small Business plugin, because its calculations are built for US federal tax. For any non-US business, the skill tells Claude to say so in one line and stop the US math. Its sample wording is: "The quarterly-estimate and 1099 paths here are built for US federal tax. Your books are in the UK, so I'll get your closed-books packet ready for your accountant instead of a US estimate."

Claude is then to offer `/close-month` for the periods in scope. The skill forbids running a US calculation on a non-US business, and it also forbids relabeling one as a generic estimate.